Two developers at a restaurant inventory company disagree. One wants to ship only access to the stock data. The other says Claude also needs instructions for the weekly reorder routine, and worries that customers would have to install two separate things.

Most Claude plugins for a product include both pieces. The MCP connector lets Claude reach the product, and the skills make Claude use it the way the developer intends. Everything in the plugin is packaged together, so one listing gives people all of it.

The first developer's approach fits a narrower case: a connector with a few well-named tools that Claude can use without guidance may not need skills. A multi-step reorder routine with its own defaults is the kind of workflow that skills are for, so this team packages the connector and the skills in one plugin.